Who decided, what context and motivation lay behind the choice, which options were weighed, why one approach won, and what steps implement it: a person reading about a Model Context Protocol (MCP) decision should find answers to all five questions in its public write-up. Those five elements make up the contents of MCP decision documentation as defined by SEP-994, the communication guidelines SEP dated 2025-07-17.